A file's name, type, size and hash can be read from a Claude Enterprise chat message before the file is downloaded. In the Claude Compliance API's example response for Get chat messages, these appear as `filename`, `mime_type`, `size_bytes` and `md5`, next to an `id`. The example's user upload in `files` adds `created_at`, while its `generated_files` entries, such as this one, do not show that field:

```json
{
  "id": "claude_gen_file_01TbR8wAcCeFhJkLnPqStUvX",
  "filename": "requirements_summary.csv",
  "mime_type": "text/csv",
  "size_bytes": 2048,
  "md5": "89968669461d95416549937168269d6b"
}
```